When in-house litigation counsel want to record a development on a matter, whether a status change, a re-assessed risk, a moved deadline or a change in settlement authority, the record needs two writes: a dated entry added to the matter's history file and a refresh of the matter's log row. In the anthropics/claude-for-legal repository on GitHub, the litigation-legal plugin handles both through the `/matter-update` skill. Users call it with `[slug] [brief event description]`, where the slug names the matter being updated.